**Q: I assumed `clear_at: "next_user_message"` was a generally available Claude API field. Can I just add it to a message?**

Adding the field isn't enough on its own. It marks a turn-scoped system message, a `role: "system"` entry in `messages` that the API clears once a later user message exists. Turn-scoped system messages are in beta, and they require the beta header `mid-conversation-system-clear-at-2026-08-21`.

In the Python SDK, you supply it on a `client.beta.messages.create` call through this argument:

```python
betas=["mid-conversation-system-clear-at-2026-08-21"]
```

If you want the message to remind Claude Fable 5.1 to batch its tool calls and you aren't using the beta, put the reminder in a text block after the `tool_result` blocks in the same user message.